**Q: Migration checklist question: moving from Claude Haiku 4.5 to Claude Haiku 5.5, will the API reject the `max_tokens` numbers we already have in config?**

No, the values you set for Claude Haiku 4.5 stay valid on Claude Haiku 5.5. A valid limit can still be too small, though. Thinking tokens count toward `max_tokens`, and adaptive thinking (the model deciding when and how much to think) is on by default on Claude Haiku 5.5. The thinking and the visible answer therefore draw on the same limit.

With a small `max_tokens`, the response can stop after a `thinking` block and before any text appears. The request is accepted, but you have no answer to read. Look through your config for the lowest limits first and revisit those, since they are the ones exposed to this.